**Q: In my Zoom Video SDK Windows app I plan to subscribe to each participant's video inside `onUserJoin`, since that's when they appear. That's the right place, isn't it?**

It isn't. Subscribe to video in `onUserVideoStatusChanged`. The Zoom plugin's delegate methods reference for `IZoomVideoSDKDelegate` marks this as important in its template ("Subscribe to video here, not in onUserJoin") and repeats it in its table of key callbacks, where `onUserJoin` is described as "Track new users (but don't subscribe video here!)". Keep `onUserJoin` for tracking who has joined and move the subscription.

```cpp
void onUserJoin(IZoomVideoSDKUserHelper* helper,
                IVideoSDKVector<IZoomVideoSDKUser*>* userList) override {
    // track new users only
}

void onUserVideoStatusChanged(IZoomVideoSDKVideoHelper* helper,
                              IVideoSDKVector<IZoomVideoSDKUser*>* userList) override {
    // subscribe to video here
}
```